A wine shop's recommendation agent has noted that a regular customer dislikes Riesling, which is wrong. The owner's developer considers starting a chat just to talk the agent into correcting its own notes, and she also wants a copy of everything it has saved.

No such chat is needed when the notes live in a Claude Managed Agents memory store (beta), a collection of text documents kept across sessions. Each document, called a memory, is addressed by a path such as `/formatting_standards.md`, and a developer can read and edit it directly through the API or the Claude Console.

That direct access covers three jobs. Tuning means fixing the Riesling entry by hand. Importing means loading existing customer notes into the store. Exporting means reading memories out for use elsewhere, for example starting from the listing at `GET /v1/memory_stores/{memory_store_id}/memories`.